"These results seem surprising and I want to understand them better" tells a reviewer of statistics what the reader is after, and so does "I'm considering citing this extensively". A statement of purpose like these belongs in the message whenever a user uploads a paper and its supplementary data for Claude to verify in Claude.ai. The files supply the material, and the user's own words supply the reason for examining it.